**Q: A colleague told me I can't just pass the Zoom Video SDK's raw frames to my UI toolkit on Linux and that I have to convert them to RGB first. True?**

Your colleague is right. The Zoom plugin's Linux Video SDK guide, in Anthropic's knowledge-work-plugins repository, says YUV-to-RGB conversion is required for rendering, because most UI frameworks expect RGB or RGBA rather than YUV. The SDK's Raw Data Pipe delivers video as YUV420, with separate planes for brightness (Y) and color (U and V), and on Linux that pipe is the only rendering option. The guide's pattern is therefore to convert each received frame to RGB and then draw it with Qt, GTK, SDL or OpenGL.